**I'm fairly new to all this and I'm curious how people use Claude outside my own city. I heard Code with Claude had a panel comparing a few countries. What were the speakers supposed to cover?**

You are probably thinking of "Same model, three different worlds: Japan, India, Australia". Anthropic billed that Code with Claude session as a comparison among three builders, each of whom anchors a local Claude community. They were to compare "ground truth from their scenes" on four questions: who is actually building, what is taking off in each region, what is still missing, and what should get built next. The description names Tokyo, Mumbai and Melbourne as places where Claude is identical but the things built with it look completely different.